`putAdditionalHeader()`, `putAdditionalQueryParam()` and `putAdditionalBodyProperty()` are builder methods on params classes in the Anthropic Java SDK, such as `MessageCreateParams`. They attach undocumented parameters to a Claude API request. In this usage the header and query parameter values are strings, while the body property is wrapped in a `com.anthropic.core.JsonValue`. The snippet shows only the extra parameters:

```java
import com.anthropic.core.JsonValue;
import com.anthropic.models.messages.MessageCreateParams;

MessageCreateParams params = MessageCreateParams.builder()
    .putAdditionalHeader("Secret-Header", "42")
    .putAdditionalQueryParam("secret_query_param", "42")
    .putAdditionalBodyProperty("secretProperty", JsonValue.from("42"))
    .build();
```